Anthropic's small-business plugin includes the grant-rfp-writer skill, which runs a go/no-go check before an organization commits to a bid. When an award is paid on a reimbursement basis, that check adds a specific question about cash flow. The skill's stated reason is that floating six months of costs has broken small nonprofits that won awards of this kind.